Getting rid of a custom skill you uploaded to Claude can be undone later by uploading its file again. Removal begins in the skills list, where clicking the skill opens its details. Turn it off first, using the toggle at the upper right. The "..." button beside that toggle then offers the option that removes the skill entirely, and a confirmation prompt follows. Both the menu option and the confirming button are labeled "Delete."